Cache writes and cache reads have their own rates when counted against Priority Tier input capacity, the committed input tokens per minute in the Claude API's legacy service tiers feature (existing commitments only).

| Input token type | Capacity used per token |
| --- | --- |
| Ordinary input | 1 |
| Cache write, 5-minute TTL | 1.25 |
| Cache write, 1-hour TTL | 2.00 |
| Cache read | 0.1 |

TTL means time to live. The figures describe capacity consumption; the price of a cache read differs by model.